An entity's wallets interact with outside addresses that TRES Finance has not yet identified, and someone has to say who owns them. During onboarding, every such unidentified external address is pulled from the entity's transactions and written to an XLSX workbook, which the user reviews and labels. This is the sixth step of `tres-onboarding` in the TRES Finance plugin for Claude Code, and the sub-skill that performs the export is `tres-export-3rd-party-contacts`.